A two-person team is launching a grant-writing assistant in which nonprofits pay for Claude usage from their own accounts. The draft FAQ tells anyone with a question about those charges to contact Anthropic.

Linked billing, the beta Claude Platform OAuth feature behind this setup, assigns support the other way. The app owner handles everything about the app, and that includes the Claude usage it bills to customers. From Anthropic, customers get just two things: the approval page and the Linked platforms page in their Claude Console. Any other question about the assistant, such as why a draft caused a given amount of usage, belongs to the team. The FAQ should drop the redirect and state clearly how a nonprofit can reach the assistant's developers.